**Q: I hit "Permission denied" with PulseAudio while using the Zoom Video SDK on Linux. I've heard that adding myself to the audio group fixes it instantly in my current session. True?**

The group part is right, but the "instantly" part is mistaken. For a "Permission denied" problem, the Zoom plugin's PulseAudio guide in the anthropics/knowledge-work-plugins repository adds your user to the `audio` group:

```bash
sudo usermod -aG audio $USER
```

After running it, the guide says to log out and log in again. Treat that as a required part of the fix rather than an optional extra, and retry your Zoom Video SDK app only once you have signed back in.